**Does self-hosting make Claude Managed Agents zero data retention?**

*If the sandbox runs on my own machines, I assume ZDR applies automatically and transcripts vanish after each session. Correct?*

Not as a general rule. Claude Managed Agents (beta) is not eligible for zero data retention (ZDR). The single exception is self-hosted Managed Agents under Legacy ZDR, so both conditions have to hold: self-hosting on its own isn't the exception.

As for transcripts, Managed Agents sessions are stateful resources. A session's transcript persists until you delete it, so don't count on it disappearing when the session ends.